**How to structure a call in a Zoom Video SDK Flutter app**

This procedure follows the video-sdk skill of the partner-built Zoom plugin for Claude, found in Anthropic's knowledge-work-plugins repository on GitHub. The skill's "SDK Architecture Pattern" page characterizes the Zoom Video SDK Flutter wrapper as offering helper-centric APIs together with event constants, and its usage pattern involves both. The first two steps concern the call that the app makes, and the last two concern the event that the app handles.

1. **Resolve the object.** Obtain the helper or the session object that the operation needs.
2. **Make the call.** Invoke the async method.
3. **Handle the event.** Process the event callback and the state transitions. The wrapper's event channel runs through `ZoomVideoSdkEventListener` and the `EventType` constants.
4. **Refresh the app.** Update the UI or the store from the event payload.

In this sequence, the data for the final update comes from the event payload, and the update follows the processing of the callback.

The same page adds three pieces of design guidance for the code that surrounds these steps:

- Keep the mapping from events to state centralized, so that it lives in one place in the app.
- Treat the SDK's enums and errors as versioned contracts.
- Put helper calls behind adapter methods, meaning methods of the app's own that wrap the calls to the helpers. The skill's stated reason for this isolation is easier upgrades.